New data scientists at a car-parts manufacturer always run out of Claude budget early, so the developer of the onboarding portal wants to file an ask for more on each hire's behalf on day one. She cannot find a call that does it.

No such call exists. In Claude Enterprise, a spend limit increase request is created when the member clicks **Request more usage** in claude.ai, and requests are not created through the Spend Limits API. The API lists, approves and denies them.

Each request has a `status` of `pending`, `approved` or `denied`. Both `approved` and `denied` are terminal, and a member has at most one `pending` request at a time. The portal can tell hires where the button is. To raise a limit with no request involved, it can set a per-user override with `POST /v1/organizations/spend_limits`, which needs the `write:spend_limits` scope.